**Which calls need a result from your code?**

Your application answers calls to its own tools and leaves calls to the advisor model alone. With the beta advisor tool on Claude's Messages API, both kinds can show up in `response.content`, so a Python loop filters by type when building replies:

```python
results = [
    {"type": "tool_result", "tool_use_id": block.id, "content": "Replace with your tool output."}
    for block in response.content
    if block.type == "tool_use"
]
```

The executor model's advisor consult fails that filter, because it arrives as a `server_tool_use` block with the name `advisor`. The loop uses that block only to set its `advisor_called` flag.